Players of Oksana's text adventure game stay in one conversation with Claude for a whole evening, and she needs a ceiling at which the history shrinks so that requests never grow past what the model accepts.

In the Claude Cookbook recipe "Session memory compaction" (Python, Anthropic SDK, `claude-sonnet-4-6`), the `InstantCompactingChatSession` class has a constructor parameter for that ceiling. `context_limit` is the point at which the conversation is compacted so that it does not exceed model limits. Compacting here means swapping in session memory, a summary that was prepared earlier in the background. The demo default is 12000 tokens, written out explicitly here:

```python
session = InstantCompactingChatSession(
    system_message="You narrate a text adventure game",
    context_limit=12000,
)
```

This parameter does not decide when the summary is first written. A separate, lower threshold, `min_tokens_to_init` (default 7500), controls that.